**Configuring a proxy in front of Amazon Bedrock for token counting**

A proxy that requires your custom headers on every request needs an exception when it sits between the Claude apps gateway and Amazon Bedrock: let `/model/{id}/count-tokens` through without them. That path is Bedrock's `CountTokens` call, which the gateway uses to serve `/v1/messages/count_tokens` and when a client abandons a request. It's one of two request types that omit the upstream's static headers, the other being the Workload Identity Federation token exchange. The headers in question come from the `headers:` setting, available from Claude Code v2.1.277 on all replicas.